Several requests can belong to a single tool call from a self-hosted Claude Managed Agents server, and the same holds for a tool listing. Each of those requests presents the identical signed JWT that names the agent. A gateway handling them keeps that JWT to itself and reaches the tool with a credential of its own. It also has to let the later requests through, which means that it accepts a repeated value in the token's `jti` claim.